# How to pass a plugin option to a Claude Code hook script

A Claude Code plugin can have option values, such as a `webhook_url` option, that its command hooks need. The way to reach the value depends on whether the hook sets `args`.

**1. With `args`: use `${user_config.*}`.** Setting `args` puts the hook in exec form, where `command` is resolved on `PATH` and spawned without a shell, and each `args` element is one argument. Claude Code substitutes `${user_config.*}` values into `command` and into each element as plain strings, so no shell re-parses them.

```json
{
  "type": "command",
  "command": "node",
  "args": ["${CLAUDE_PLUGIN_ROOT}/scripts/notify.js", "${user_config.webhook_url}"]
}
```

Exec form is also the recommended form for this hook because it references the `${CLAUDE_PLUGIN_ROOT}` path placeholder, which then needs no quoting.

**2. Without `args`: read the environment variable.** A hook that omits `args` is in shell form. If its `command` references `${user_config.*}`, it fails with an error instead of running; versions before v2.1.207 did substitute the values there. The option is available as `$CLAUDE_PLUGIN_OPTION_<KEY>`, here `$CLAUDE_PLUGIN_OPTION_WEBHOOK_URL`:

```json
{
  "type": "command",
  "command": "node \"${CLAUDE_PLUGIN_ROOT}\"/scripts/notify.js \"$CLAUDE_PLUGIN_OPTION_WEBHOOK_URL\""
}
```

**3. Locate directories from inside the script.** Both forms support the same path placeholders. A script launched either way can read the `CLAUDE_PROJECT_DIR` environment variable, and a plugin's hook scripts can also read `CLAUDE_PLUGIN_ROOT` and `CLAUDE_PLUGIN_DATA`.